# How to diff captured Claude API requests for edits to earlier turns

On models with preserved thinking, such as Claude Fable 5.1 and Claude Haiku 5.5, the `signature` on each `thinking` block records the conversation that produced it: the `system` prompt, the set of `tools`, and every earlier message. When an application changes any of that between requests, the reasoning after the edit is lost or the request fails. The Python script `prefix_diff.py`, part of the preserved-thinking migration workflow, finds those changes.

**1. Prepare a capture.** Store one conversation per `.jsonl` file, with one request body per line in the order sent.

**2. Run the script on the file.**

```text
python3 shared/preserved-thinking-migration/prefix_diff.py captures/conversation-0001.jsonl
```

It walks through the conversation and compares each request with the one that follows.

**3. Read the result for each pair.** A pair comes back as `MATCH` or `MISMATCH`. A mismatch carries a verdict written in the API's vocabulary:

```text
kind=system_changed; pattern=system_rerendered; sections=system; changed_validated=system.0
```

**4. Go to the attribution line.** It names the site of the edit and the first character that differs:

```text
system[0] changed at char 53: "... Be concise." -> "... Be concise. Current time: 2026-09-02T15:04:05Z."
```

Here a timestamp was appended to the system prompt in the later request.

**5. Check that the pair tested something.** Look for `replayed thinking blocks in the later request: N`. If N is 0, the later request held no thinking block to check, so the pair says nothing about preserved thinking. Expect this on the first pair of each conversation, and in harnesses that strip thinking before resending.